**From a mounted token file to a configured Anthropic SDK**

Mounting a projected service account token is only part of preparing a self-managed Kubernetes pod for the Claude API under Workload Identity Federation (WIF). The Anthropic SDK also needs the file's location and the IDs for the token exchange. If the volume is mounted at `/var/run/secrets/anthropic.com` and the projection's `path` is `token`, the pod spec puts `/var/run/secrets/anthropic.com/token` in `ANTHROPIC_IDENTITY_TOKEN_FILE`. The rule's `fdrl_...` ID goes in `ANTHROPIC_FEDERATION_RULE_ID`, the organization's ID in `ANTHROPIC_ORGANIZATION_ID`, and the `svac_...` ID in `ANTHROPIC_SERVICE_ACCOUNT_ID`. The `wrkspc_...` ID, required when the rule covers multiple workspaces, goes in `ANTHROPIC_WORKSPACE_ID`.